**I always assumed models from one vendor share reasoning both ways. Is that so for Claude Fable 5.1 and Claude Opus 5.5?**

It works in one direction only. Claude Opus 5.5 can't read thinking blocks from Claude Fable 5.1, so when you switch a conversation from Fable 5.1 to Opus 5.5, the Claude API drops them for that request and Opus 5.5 replies without that reasoning, with no error. Switch back with the full history and Fable 5.1 reads its earlier blocks again, along with the block Opus 5.5 wrote. Both models' blocks remain valid under preserved thinking for two reasons: the API never modifies your messages, and dropping a block doesn't count as changing the conversation.